**Q: How do I see what work an environment has in the Claude API beta, dig into one item, and edit its metadata?**

Three work item endpoints handle this, all nested under the environment's path:

```
GET  /v1/environments/{environment_id}/work
GET  /v1/environments/{environment_id}/work/{work_id}
POST /v1/environments/{environment_id}/work/{work_id}
```

List Work Items, the first, lists the work items in an environment. Get Work Item adds a `{work_id}` and retrieves detailed information about that specific item. Update Work Item is a POST to the same path as Get Work Item, and it updates the work item's metadata with merge semantics, so what you send is merged into the existing metadata.